**Code review: "Enable drop_block and refresh tools on reconnect"**

Context: an agent on the Claude API using Claude Fable 5.1, which has preserved thinking. A thinking block fails the API's prefix check when anything sent before it has changed. The pull request adds `drop_block` (drop the failing blocks) to the shared production request builder and rebuilds `tools` whenever a connector reconnects.

**Blocking: the production builder.** The `drop_block`/`error` field opts requests into enforcement individually. That property lets us replay a test slice under enforcement without affecting users. In the shared builder it enforces every request, and each conversation with edited history starts losing reasoning at once, or failing if the value is `error`. Please move it to the replay configuration until the history fixes land.

**Blocking: rebuilding tools on reconnect.** This is one of those history edits. Pin each tool's text for the whole conversation and replay it, accepting that it is stale but valid. If we have the `inline-tools-2026-09-15` beta, send the new definition by value instead.

**On the author's suggestion to use `tool_addition`.** Under `mid-conversation-tool-changes-2026-07-01` it works by reference, so it cannot convey a new description for the same tool, and a re-listing connector does not map onto it naturally. The strict workaround has three parts: a new tool name declared with `defer_loading: true`, a `tool_addition` for that name, and a `tool_removal` for the old one. Freezing is the simpler answer.

**Suggestion: observe production safely.** On requests where the check is not enforced by default, the preserved-thinking beta header sent without the field yields `thinking_mismatch_allowed` entries. Logging them locates edits while the model's input stays the same. Read the count as a floor on what `drop_block` would remove.